**Briefing: Storing User OAuth Scopes in a Zoom Integration**

*What this comes from.* The GitHub repository anthropics/knowledge-work-plugins hosts a partner-built Zoom plugin for Claude. Its file `skills/general/references/authorization-patterns.md` deals with role-based access control and with middleware that validates permissions for Zoom API integrations. The file cautions that its contents are implementation patterns for the developer's own backend and are not the mechanisms Zoom uses internally.

*The constraint.* According to that reference, Zoom returns scopes during the OAuth token exchange, and API calls do not return them. A User OAuth access token is opaque, so its scopes cannot be read from the token afterward. The example `getTokenInfo` function, which looks up a token's scopes, throws an error in that case:

```javascript
throw new Error(
  'User OAuth token scopes must be stored during token exchange. ' +
  'Cannot retrieve scopes from an opaque access token.'
);
```

*Where the scope appears.* The exchange takes place in the example function `handleOAuthCallback(code)`. It POSTs to `https://zoom.us/oauth/token` with three params: `grant_type: 'authorization_code'`, the `code` it received, and `redirect_uri`. For credentials, the request's auth username is the client ID and its password is the client secret. A comment in the reference shows the shape of the response:

```
{
  "access_token": "...",
  "token_type": "bearer",
  "scope": "user:read meeting:write ...",
  "expires_in": 3600
}
```

*What the application must do.* On receiving this response, the application writes the `scope` value to its database alongside the token, so that it is available when permissions are checked.